So that a reader always knows where to look, every Claude for Legal dashboard is meant to look the same, with no clever layouts. A single line opens it, saying what it is, when it was generated and what it covers. Summary stats follow, then the reviewer note, the chart or charts, and the table. Last comes a "What next?" decision tree that repeats the options given in the text output. This six-part order comes from the dashboard template, `references/dashboard-template.md`, in Anthropic's claude-for-legal repository.